**I assumed `anthropic-version` was mandatory. Is it needed for the chat project usage call, and what value should I put?**

On Get Chat Project Usage (`GET /v1/organizations/analytics/apps/chat/projects` in the Claude API), the `anthropic-version` header is optional, so the endpoint doesn't demand it. When you include it, Anthropic's example request uses the value `2026-10-21`:

```bash
curl https://api.anthropic.com/v1/organizations/analytics/apps/chat/projects \
    -H 'anthropic-version: 2026-10-21' \
    -H "Authorization: Bearer $ANTHROPIC_API_KEY"
```

What the endpoint does require is an API key with the `read:analytics` scope, passed above as a bearer token, and it is available to organizations on a Claude Enterprise plan.